**We moved our Claude app to a newer model generation, tried a cheaper tier, and it flunked our eval. So that tier just can't do the job, right?**

Don't write it off until you have looked at your prompt. Cruft that survives a migration, meaning leftover material from the prompt written for the older model, can make a capable cheaper tier fail falsely. This happened in a measured migration on an ordinary-workload eval. The lower tier at low effort failed while the cruft was still in place. Once the prompt was clean, a re-probe of the same tier and effort passed, and that configuration was the eventual winner of the cost search. If the tier failed under an uncleaned prompt, test it again after the cleanup.